**Q: I turned off `cc-plugin-diff` and now `/diff` shows the older viewer. What keys get me around in it?**

That is Claude Code's earlier diff viewer, which `/diff` opens outside fullscreen rendering when the `cc-plugin-diff` mod is disabled in `/plugin`. Its keys are in the `DiffDialog` keybinding context, and several behave differently in the file list and in the detail view:

- Escape (`diff:dismiss`) closes the viewer. From the detail view it returns to the file list instead.
- Left (`diff:previousSource`) and Right (`diff:nextSource`) switch to the previous or next diff source.
- Up or K (`diff:previousFile`) selects the previous file, or scrolls up one line in the detail view.
- Down or J (`diff:nextFile`) selects the next file, or scrolls down one line in the detail view.